**The clinic memo suggested some cases and statutes. Safe to cite?**

Not until you check them. The output of the memo skill in Anthropic's claude-for-legal legal-clinic plugin carries a notice headed "Cite verification — required before use." It says that any suggested framework rules, cases or statutes were generated by an AI model and have not been verified. Before relying on a citation or including it in client work, the student must run it through Westlaw, CourtListener or the clinic's research platform to confirm its accuracy and its current good-law status. Unverified citations are to be flagged to the supervisor.